A developer prototyping an event-ticketing concierge in Python has just received the address and token for a hosted tool server. Before tuning anything, she wants the smallest call that gives Claude every tool on it.

The MCP connector, in beta, connects the Messages API to remote Model Context Protocol (MCP) servers. This Python SDK call to `claude-opus-5-6` enables all tools with default configuration:

```python
client = anthropic.Anthropic()

response = client.beta.messages.create(
    model="claude-opus-5-6",
    max_tokens=1000,
    messages=[{"role": "user", "content": "What tools do you have available?"}],
    mcp_servers=[
        {
            "type": "url",
            "url": "https://example-server.modelcontextprotocol.io/sse",
            "name": "example-mcp",
            "authorization_token": "YOUR_TOKEN",
        }
    ],
    tools=[{"type": "mcp_toolset", "mcp_server_name": "example-mcp"}],
    betas=["mcp-client-2025-11-20"],
)

print(response)
```

The toolset has only `type` and `mcp_server_name`, so defaults apply and each tool is enabled. She substitutes her own URL and token, and keeps `name` and `mcp_server_name` identical.